Before committing to a reporting project, a data engineer at a language-learning company wants to see real numbers on one day of her colleagues' Claude Code activity, straight from a terminal.

One cURL call to the Claude Code Analytics API, part of the Admin API on the Claude API, is enough:

```bash
curl "https://api.anthropic.com/v1/organizations/usage_report/claude_code?starting_at=2025-09-08&limit=20" \
  -H "anthropic-version: 2026-10-21" \
  -H "x-api-key: $ANTHROPIC_ADMIN_KEY"
```

The `starting_at` parameter picks the UTC day, here September 8, 2025, and `limit=20` asks for 20 records per page. The `anthropic-version` header is set to `2026-10-21`, and `x-api-key` carries her Admin API key from the `ANTHROPIC_ADMIN_KEY` environment variable. A key scoped to a single workspace would not work in its place. The response shows the organization's aggregated metrics for that date.